The tres-ledger-link skill in the TRES Finance plugin for Claude Code gives fixed value lists for four ledger URL parameters. `transactionView` accepts `readyPending` (the default), `onlyReady`, `onlyPending` or `onlyDeleted`. `transactionType` accepts any of `isManual` and `onlyPlug`. `missingCounterMatchedTransfers` accepts `all` (the default), `false` for transactions that have a counter transfer, or `true` for those with no counter transfer. `balanceFactor` accepts `1` for inflow or `-1` for outflow and typically holds a single value.

```
?transactionView=onlyPending&balanceFactor=-1
```